About 40% is the reduction in running cost that Anthropic estimated for a typical token-billed workload moving from Claude Opus 5 to its successor. For anyone paying per token, the gap was expected to be widest in long-running, high-context sessions, a pattern Anthropic had seen grow more common in Claude Code during the preceding six months. The model behind this estimate is Claude Opus 5.5.